**Reading a 403 when disabling a federation rule for a workspace**

If a Claude API request to disable a workload identity federation rule for a workspace comes back with HTTP status 403, look at `error.details.error_code` in the response body. One value that can appear there is `sandbox_egress_restricted`. Error handling should also cover the general HTTP errors that any method can return, since those apply as well to this endpoint, Remove Federation Rule Workspace (`DELETE /v1/organizations/federation_rules/{federation_rule_id}/workspaces/{workspace_id}`).